Two checks are recommended when an Android project lacks dependencies or view binding configuration that the Zoom Contact Center Android SDK expects. First, the project should match the SDK package's module requirements. Second, its build config should be aligned with the current SDK release notes. The Zoom plugin for Claude gives these steps in its Contact Center Android troubleshooting guide, where the gaps are named as the cause of `NoClassDefFoundError` or viewBinding errors.